**What would let an attacker read requests sent through an MCP tunnel?**

Reading the payloads of Model Context Protocol (MCP) requests becomes possible for someone who can pose as the proxy running in your network. For MCP tunnels on Claude Platform, a research-preview feature, a pair of stolen credentials opens that attack: one of your TLS private keys together with your tunnel token. Handle each of the two as a high-value secret, since holding both could enable the impersonation.